Landscaping crews use a dispatch assistant that always checks the weather but reads the job calendar only when a foreman asks about bookings. Its Python backend should offer the calendar server's tools at that point without rewriting its tool list.

Adding an MCP server mid-conversation, a Messages API beta, does this through `client.beta.messages.create`. The `get_weather` tool remains in `tools`, the connection goes in `mcp_servers`, and a system message placed after the user turn adds the server's `mcp_toolset`. Use only one `mcp-client` header, and check that the platform accepts it.

```python
import anthropic

client = anthropic.Anthropic()
response = client.beta.messages.create(
    model="claude-opus-5-6",
    max_tokens=1024,
    betas=["inline-tools-2026-09-15", "mcp-client-2026-09-15"],
    mcp_servers=[{
        "type": "url",
        "url": "https://mcp.example.com/calendar",
        "name": "calendar",
        "authorization_token": "YOUR_TOKEN",
    }],
    tools=[{
        "name": "get_weather",
        "description": "Get the current weather for a location.",
        "input_schema": {
            "type": "object",
            "properties": {"location": {"type": "string", "description": "City name"}},
            "required": ["location"],
        },
    }],
    messages=[
        {"role": "user", "content": "Which jobs are booked for Friday?"},
        {"role": "system", "content": [{
            "type": "tool_addition",
            "tool": {
                "type": "tool_definition",
                "definition": {"type": "mcp_toolset", "mcp_server_name": "calendar"},
            },
        }]},
    ],
)
```